**Claude Tag settings are defined one by one**

Every Claude Tag setting comes with its own values, its own limits and its own inheritance rule. Settings for Claude Tag (Claude working in Slack) exist at three levels: the organization's Slack defaults in claude.ai, each workspace, and each channel. A channel or workspace object in the beta Claude Tag API, available to Claude Enterprise organizations, lists `enabled`, `instructions`, `model`, `environment_id`, `guest_policy` and `reply_mode`. What holds for one of these can't be assumed for another.